Grace's startup fine-tuned an open-weight language model for its customer chat feature, and she now has to decide whether to run it live for users. Every additional GPU copy of the model comes out of a budget that cannot grow, and signing a multi-year capacity contract is off the table.

The AWS Startups Solution Architecture plugin, from the AWS Startups Solution Architecture team and listed in the Claude marketplace, has a skill for this decision: self-hosted-llm-serving. Its listing says to use it when a startup that pays for every GPU replica from a fixed cost ceiling, and cannot commit to capacity for years, decides whether to serve an open-weight or fine-tuned LLM online. Grace's question concerns online serving, so this skill fits; the plugin's separate self-hosted-llm-batch-inference skill covers offline work instead.